**Q: When I stream from Claude asynchronously in Java and never configure any threads, where does the work run? I assumed it ties up the thread that started it.**

It doesn't. Out of the box, async streaming in the Anthropic Java SDK uses an `Executor` backed by a cached thread pool, so the stream proceeds without blocking the current thread. That pool is dedicated to streaming and belongs to the individual client.

```java
client.async().messages().createStreaming(params).subscribe(chunk -> IO.println(chunk));
```

With `client` as an `AnthropicClient` and `params` as a `MessageCreateParams`, this call relies on the default pool. (`IO.println` is JDK 25 style.) To replace the default, pass your own executor as the second argument to `subscribe()`, or set `streamHandlerExecutor` on the client builder.